**Q: I don't think I have many connections. Does the lead-finder skill in Anthropic's Small Business plugin still look for ways to get me introduced?**

It does. The skill tells Claude to hunt for warm paths, meaning routes to a prospect through an existing relationship. The method is to cross-check target companies against the owner's existing customer list, shared associations and overlapping geography.

According to the skill's scoring guide, a referral route converts several times better than anything cold, and owners consistently underestimate how many referral routes they already have. The scoring reflects this: a shared customer or mutual connection who would make an introduction earns 10, the highest score for reachability, the component that measures how directly the owner can reach the decision-maker.